**Headers for updating a Managed Agents session?**

The beta Update Session endpoint of the Claude API (`POST /v1/sessions/{session_id}`) lists three headers, each of them optional: `anthropic-version` takes a string, `anthropic-beta` takes an array of beta values, and `anthropic-workspace-id` takes a string.

Anthropic's example request to `api.anthropic.com` sets the first two of those with these values:

```
anthropic-version: 2026-10-21
anthropic-beta: managed-agents-2026-04-01
```

That example leaves out `anthropic-workspace-id`. Alongside the two headers above, it sends `Content-Type: application/json` for the JSON body and an `Authorization: Bearer $ANTHROPIC_API_KEY` header that carries the API key.